**`project_read` result of the `Projects` tool**

The `project_read` method of the `Projects` tool in the TypeScript Agent SDK returns a project doc in one of two ways, depending on size. A small text doc comes back inline, as the string in `content`. A larger doc is written to a file instead, and `local_file` holds that file's path. Both fields are optional in the type.

```typescript
{
  method: "project_read";
  notice?: string;
  path: string;
  file_kind?: string;
  content?: string;
  local_file?: string;
  created_at: string | null;
}
```